Every morning a freelance bookkeeper powers on her Debian machine, opens a terminal and types `sudo modprobe vhost_vsock` from a sticky note. If she forgets, Claude's long-task area complains about a missing kernel module.

That area is Cowork, the part of the Claude desktop app (in beta on Linux) for longer agentic work, and the message is "Cowork requires the `vhost_vsock` kernel module". Her daily ritual exists because `modprobe` loads the module for the current boot only. Running this once makes it load on every boot:

```bash
echo vhost_vsock | sudo tee /etc/modules-load.d/vhost_vsock.conf
```

If the module isn't loaded in the current session, she still runs `sudo modprobe vhost_vsock` and restarts the app, which checks requirements only when it launches.